For a podcast transcription agent, a dispatcher grabs each incoming job and spawns a short TypeScript process to handle it. Those processes never exit, because each one keeps waiting for more work.

The processes call `run()` on `EnvironmentWorker`, the SDK's worker for self-hosted Claude Managed Agents (beta). `run()` (Go: `Run()`) continues indefinitely and picks up sessions as they arrive.

The fitting method is `handleItem()` (Python: `handle_item()`; Go: `HandleItem()`). It serves a single work item that a poller has already claimed, whether `ant beta:worker poll --on-work` or your own code, and returns once the worker finishes with that item's session.

It accepts `workId`, `sessionId`, `environmentId`, and `workSecret` (Python: `work_id`, `session_id`, `environment_id`, `work_secret`; Go: `WorkID`, `SessionID`, `EnvironmentID`, `WorkSecret`). Any value left out is read from the matching `ANTHROPIC_*` environment variable. The CLI poller does not set `ANTHROPIC_WORK_SECRET`, so you supply that one.